An engineer at a logistics company is planning an agent that books freight in several steps. One of its tools takes a shipment made of nested parts: an origin, a destination and a set of package details. He wonders whether an ordinary tool definition is enough for something this layered.

His design matches the cases that strict tool use on the Claude API is meant for. The feature, switched on with `strict: true` in a tool definition, holds Claude's tool inputs to the tool's JSON Schema. It is the choice in four situations: validating tool parameters, building agentic workflows, ensuring type-safe function calls, and handling complex tools with nested properties. The freight agent is an agentic workflow, and its shipment tool has nested properties, so he sets `strict: true` on that tool's definition.